**Q: Factory went with the Claude 3 models for its Droids, right? Why those?**

Yes. According to Anthropic's case study on Factory, the company chose the Claude 3 model family. Droids are Factory's autonomous systems for software engineering work, built to analyze codebases, make decisions and carry out tasks with minimal human intervention. Building systems like that required AI models capable of complex reasoning, planning and decision-making, and the case study says Factory found what it needed in the Claude 3 family. Two members of that family appear in Factory's setup as the case study describes it: Claude 3 Opus and Claude 3 Haiku.